"Will the library keep me signed in?" asks a developer who is setting up a museum's exhibit-caption tool in Ruby. She signed in once from the terminal, set no environment variables, and has just upgraded her gem to 2.22.0 on the assumption that a recent version refreshes the login in the background.

That assumption is wrong for Claude Managed Agents code built on the `anthropic` gem. Through at least version 2.22.0, the Ruby client never renews a sign-in made with the `ant` CLI command `ant auth login`. It can read such a profile as a credential, but it does not refresh it. The words "at least" matter, because a later version number is no guarantee of renewal.

The same default constructor also resolves `ANTHROPIC_API_KEY` or `ANTHROPIC_AUTH_TOKEN` from the environment, so she can supply one of those instead:

```ruby
client = Anthropic::Client.new
```